**Getting API credits each month through a Claude plan**

Credits for API use that come every month were added as a plan benefit on October 7, 2026. Whether a developer has them depends on the plan held. The benefit was announced for three Claude plans, namely Team, Ultra, and Max. Subscribers to one of those plans can look up how to claim the credits under "API credits for Max, Ultra, and Team plans."